# Worked example: AI Query from disabled to a rated answer

Suppose a host runs a Windows app built on the Zoom Meeting SDK, and AI Query, the AI Companion question-and-answer feature, is supported in the meeting but disabled. This walkthrough applies the logic of the AI Companion example in the partner-built Zoom plugin (anthropics/knowledge-work-plugins), one callback at a time.

1. **Supported but disabled.** `onQueryStateSupportedButDisabled` delivers an `IMeetingEnableQueryHandler*`. The pointer is not null and `IsForRequest()` is false, so the app calls `EnableQuery()`. Had either test failed, the example would make no call.
2. **Enabled but not started.** `onQueryStateEnabledButNotStarted` delivers an `IMeetingStartQueryHandler*`. The same pair of tests passes, and the app calls `StartMeetingQuery()`.
3. **Started.** `onQueryStateStarted` delivers an `IMeetingSendQueryHandler*`, which means that questions can now be sent. The app fetches suggestions with `GetDefaultQueryQuestions()`, confirms that the returned `IList<const zchar_t*>*` isn't null, and displays each one using `GetCount()` and `GetItem(i)`.
4. **Answer rated.** A question is sent, the answer is displayed, and the user marks it as good or bad. The app passes that opinion on through `Feedback()`, a method of the `IMeetingAICompanionQueryItem` that carries the answer:

```cpp
pQueryItem->Feedback(MeetingAICompanionQueryFeedbackType_Good);
// or
pQueryItem->Feedback(MeetingAICompanionQueryFeedbackType_Bad);
```

The fourth state callback plays no part in this run. `onQueryStateNotSupported()` applies to a meeting that doesn't support AI query, and it is the only one of the four state callbacks that passes no handler.